Wealth.com's connector, part of Anthropic's Claude for Financial Advisors, gives Claude a structured view of each client's estate and tax picture. That view includes trust and will summaries, tax return insights and the full balance sheet. Advisors can then begin planning with an organized summary of the available information instead of working from documents spread across multiple systems.